**My Claude invoices carry the name on my card, but I'd like my studio's name on them. Do I need a card in that name?**

You don't need a different card. On Claude Pro, Max, and Ultra subscriptions purchased on the web, go to Settings > Billing and add or update your payment method. While doing so, check the box labeled "Use a different name on invoices". That option lets invoices carry a name other than the one tied to your payment method. Set it before your next payment, because an invoice that has already been paid can't be edited, and Anthropic's internal teams can't reissue it.